**Checking a server's configuration, roots, and Server Card in the terminal**

To compare a Server Card with the live connection, see where the card came from, or read the trust of each `extensionsInfo` entry, connect to the HTTP or SSE server and press `i`. The same view gives the server's name, version and instructions, its configuration (URL query tokens and credential headers appear masked), and the roots advertised by the client, editable with `e`. That view is the Info tab of the MCP Inspector TUI, the Inspector's terminal client.